`housing.md` is one of the practice-area intake templates for the `/client-intake` skill in Claude for Law School Clinics, a plugin in Anthropic's claude-for-legal repository. It holds the questions for housing cases. The topics listed for it are housing type, what happened, lease and payment (written as "lease/payment"), habitability, and timeline.